A session may already be under way when a developer realizes that the agent's tool setup or its MCP server setup needs adjusting. Since May 19, 2026, Claude Managed Agents has covered this case: the MCP server and tool configurations tied to an active session can be updated during that session.